**`handle_item()` sends its own stop**

`handle_item()` (TypeScript: `handleItem()`; Go: `HandleItem()`) is the `EnvironmentWorker` method that handles one work item a poller has already claimed in a self-hosted Claude Managed Agents environment (beta). It posts the stop signal for that item itself. The SDK work poller also posts a stop per item by default, once the loop body finishes, so a loop built around `handle_item()` should switch that off. Set the poller's `auto_stop` to `False` in Python, `autoStop` to `false` in TypeScript, or `AutoStop` to `param.NewOpt(false)` in Go.